**Q: With the Zoom Video SDK for Windows, the right moment to start showing a remote person's video is when they join, in `onUserJoin`, isn't it?**

No. The Windows API reference in the partner-built Zoom plugin (`anthropics/knowledge-work-plugins`) marks this as a critical timing rule: subscribe in `onUserVideoStatusChanged`, not in `onUserJoin`. A user's video may not be ready yet at join time, and subscribing then causes Error 2, `Internal_Error`. The reference labels this code as wrong:

```cpp
void onUserJoin(IZoomVideoSDKUserHelper* helper, IVideoSDKVector<IZoomVideoSDKUser*>* userList) {
    for (int i = 0; i < userList->GetCount(); i++) {
        IZoomVideoSDKUser* user = userList->GetItem(i);
        // ERROR: Video may not be ready yet!
        user->GetVideoCanvas()->subscribeWithView(hwnd, aspect, resolution);
    }
}
```

The `subscribeWithView` call belongs in `onUserVideoStatusChanged`, after a check that the user's video is on.